`none`, as the value of Claude Desktop's `remoteFileDownloads` key (Claude Desktop 5.1231.0 or later), means that users can download no files from an SSH host or a Code session in WSL. It isn't a security boundary. Users can still open those files inside Claude Desktop, and Claude can still read them. To limit which files a user can reach, review the SSH user's rights on the host.